**How to add an advisor reminder to a Python agent loop**

With the beta advisor tool of the Claude Messages API, an executor model can call a stronger advisor model during a task. This Python SDK loop reminds a `claude-haiku-5-5` executor to call its `claude-opus-5-6` advisor if it has not yet done so. Supply `task` and `run_your_tools`, which returns one `tool_result` block per `tool_use` block.

```python
client = anthropic.Anthropic()

NUDGE_TURN = 2
NUDGE_TEXT = (
    "You have not consulted the advisor yet. If the task has a non-obvious "
    "design decision or a failure mode you haven't ruled out, call advisor "
    "now before committing to an approach."
)
MAX_TURNS = 10

tools = [
    {"type": "advisor_20260301", "name": "advisor", "model": "claude-opus-5-6"},
    # ... your other tools
]
messages = [{"role": "user", "content": task}]
advisor_called = False

for turn in range(1, MAX_TURNS + 1):
    response = client.beta.messages.create(
        model="claude-haiku-5-5",
        max_tokens=4096,
        betas=["advisor-tool-2026-03-01"],
        tools=tools,
        messages=messages,
    )
    messages.append({"role": "assistant", "content": response.content})
    advisor_called = advisor_called or any(
        block.type == "server_tool_use" and block.name == "advisor"
        for block in response.content
    )
    if response.stop_reason == "pause_turn":
        continue
    if response.stop_reason != "tool_use":
        break

    results = run_your_tools(response.content)
    if results:
        messages.append({"role": "user", "content": results})
    if turn == NUDGE_TURN - 1 and not advisor_called:
        messages.append({"role": "user", "content": NUDGE_TEXT})
```

1. **Record advisor use.** An advisor call shows up as a `server_tool_use` block whose name is `advisor`. The `or` keeps the flag true on later turns.
2. **Branch on the stop reason.** On `pause_turn`, sending the conversation again lets the API finish the pending server tool. On `tool_use`, run your tools. Anything else ends the loop, and `MAX_TURNS` caps it at 10 passes.
3. **Send the reminder separately.** It follows the tool results as a second user message. The API accepts consecutive user messages, and the separation keeps the reminder from blending into tool output. In Anthropic's testing on Claude Haiku 4.5 and Sonnet executors, this shape behaved the same as a sibling block inside the results message.